**Can I keep an extra flow enabled on the deployment's client for debugging?**

*It would be handy while we bring up self-hosted Claude Managed Agents against Keycloak.*

No. **JWT Authorization Grant** has to be the only flow on that client. While you're there, confirm the related authentication settings:

* **Client authentication** is on.
* The **Credentials** tab has **Signed JWT** selected.
* The **Keys** tab has the deployment's key set imported as a **JSON Web Key Set**.

For debugging, the session's deployment log is useful. If a call that should work gets an `answer` of `invalid_client` or `invalid_grant`, the clocks on Keycloak and the deployment's servers can be the cause. They must differ by less than 30 seconds.